Omar owns the procurement process and has two complaints about documentation season. Missing approvals tend to turn up late, and when he gets a long draft he has no idea which paragraphs deserve his attention first.

Two short instructions in a Claude Cowork prompt for SOX controls documentation help him. The first brings control gaps to light while the process is being documented, at a point when they are still easy to fix:

```
Flag any step where a control looks missing.
```

The second tells him where to look first when he reviews what Claude drafted:

```
Flag anything you're not confident about.
```

Omar adds both to the prompt that asks for the process narrative, the risk and control matrix and the flowchart. One instruction points at weaknesses in the process, and the other points at uncertain spots in the draft.